Priya maintains her design agency's custom plugin marketplace, the catalog from which colleagues install plugins in Claude Desktop. After she published an update, a copywriter refreshed the marketplace, saw a success message and still had the old contents. His workaround was to add the same marketplace a second time, which changed nothing.

Both symptoms match bugs that Claude Desktop v1.24012.0 (2026-07-21) fixed. Before that release, a marketplace refresh could report success before the sync had run, and re-adding an existing marketplace did not refresh its contents. The same release added an option to keep custom plugin marketplaces up to date automatically. Priya's colleagues should update to v1.24012.0 or later and turn that option on, so that new marketplace contents arrive without a manual refresh.